**Q: Hi! Our search team and support team both build on the Claude API under one company account. Do we need a second organization to keep them apart?**

A single Claude Console organization can handle this through workspaces, which divide an organization by team, by environment, or along a similar line. Every organization already has a default workspace, and you can add more.

Add one workspace for search and another for support. Each workspace you add can have its own members, its own spend limits, and its own rate limits, so the two teams can have separate rosters and separate caps. Every request to Claude runs in one workspace, and the files and batches it creates stay there.